Hannah, who builds a writing assistant for a publishing house, lists her agent's saved memories and finds that every entry shows a path and a size but `"content": null`. She suspects that the notes were saved empty.

A `null` there does not mean that a note is empty. In List Memories, a beta endpoint of the Claude API on Amazon Bedrock, the optional `view` query parameter decides whether each memory includes its `content`. The default, `basic`, sets the field to `null`. To read the text, Hannah asks for the `full` view:

```
GET /anthropic/v1/memory_stores/{memory_store_id}/memories?view=full
```

The trade-off is page size. With `full`, one page holds at most 20 items, so a larger store takes several requests. For a plain inventory of paths, `basic` allows a `limit` of up to 100.